Recall accuracy, for Agent Skills, describes how reliably Claude selects the Skill that a request needs. It sets a practical ceiling that is separate from the Claude API's hard maximum of 20 Skills per request. Each loaded Skill places its name and description in the system prompt, where they compete for attention. With too many active, Claude might fail to pick the right Skill or might miss relevant ones entirely, so the general guideline is to limit how many load simultaneously.